Support for Agent Skills is the one condition an environment must meet before Anthropic's Claude API reference can be installed there. The files are open source and sit at https://github.com/anthropics/skills, the Anthropic skills repository. People working in Claude Code can skip that step entirely, since the same skill arrives bundled with the product. In both places its name is `claude-api`.